**When a project task needs your local database, emulator, or VPN**

Some work depends on things only your computer has: an API behind your VPN, a device emulator, a database running locally. In a Claude Code project (public beta), each task gets a thread, which is a cloud session unless you let Claude run it on your machine. For tasks with local dependencies, ask Claude to do exactly that. The thread then becomes a Claude Code session working in one of your folders, and the feature Claude uses to start it is Remote Control, which must be on for the organization on Team and Enterprise plans.